**Q: I keep seeing "role" in Bedrock examples for Claude. What does it mean, and which values will I be working with?**

The role says what type of message you are looking at. Conversations with Claude on Amazon Bedrock use two main message types:

- **User messages** have the role `"user"` and hold content you want to feed into the model.
- **Assistant messages** have the role `"assistant"` and hold content the model has produced.

Picture a chat window. When you type "Define quantum computing", that is the user message, and the AI's reply is the assistant message. Both types consist of a role and a content list. In Python, that user message would be written as:

```python
user_message = {
    "role": "user",
    "content": [{"text": "Define quantum computing"}]
}
```